# Troubleshooting real integrations in the Claude Agent SDK workshop

This entry applies to Python `@tool` handlers in the Claude Agent SDK workshop (anthropics/agent-sdk-workshop) after a mock has been pointed at a live service. Typical cases are `query_metrics` connected to Datadog, Grafana or CloudWatch, `get_calendar` connected to the Google Calendar API or Microsoft Graph, and, in projects where you added the tool yourself, `send_slack_message` connected to the Slack Web API.

**The agent crashes when the service has a bad moment.** The handler is letting an exception escape. Timeouts, rate limiting and 500 responses are normal with real APIs, and an uncaught exception brings the agent down. Catch the error and return an explanation in the `text` field of the tool result instead of raising it. A short message along the lines of "search failed, try again" gives the agent something to act on.

**The event loop is blocked while a tool waits for a response.** Check which HTTP library the handler uses. Tool handlers are `async def` functions, so `requests` is the wrong choice inside them. Use `httpx.AsyncClient` and `await` each call.

**The tool cannot find its API key.** Credentials for a new integration belong in the `.env` file, next to `ANTHROPIC_API_KEY`. A knowledge base key would be entered like this:

```
ANTHROPIC_API_KEY=sk-ant-...
KB_API_KEY=your-kb-key
```

Tool code then reads it with `os.environ["KB_API_KEY"]`. The `load_dotenv()` call in `agent_base.py` loads every entry in `.env`, so confirm that the entry is present and that the name in the file matches the name used in the code.